Key ID rules for Claude Platform OAuth (beta) client assertions cover both the JWT and the JSON Web Key Set (JWKS) behind it. In the JWT header, `kid` has to name a key that exists in your JWKS. When the named key declares an `alg`, the assertion must have been signed with that algorithm. In the JWKS itself, each signing key needs a `kid`, and a single key lacking one leaves the entire set unusable.